**Q: I assumed the model I pick barely affects what a Claude Code loop costs, and that it's all about how often it runs. Is that so?**

That assumption is mistaken. The Claude Code article "Loop engineering: Getting started with loops" states: "Your model and effort level choices are among the biggest levers on what a loop costs." A loop, in the Claude Code team's definition, is an agent repeating cycles of work until a stop condition is met. How often a routine runs does matter, and the article advises against running one more than needed. But which model you select and which effort level you set rank among the largest influences on the total.